**Letting Claude revise its own notes**

Rather than editing memory notes one at a time, a user of Claude Desktop on third-party (3P) can tell Claude in words what to change and have it add, rewrite, or remove notes. For each such request, the organization's inference provider receives the note list and whichever notes Claude reads. The place to type the request is a box on the **Claude's memory** page under **Settings > Your Claude**, which exists from Claude Desktop 20.10192.0 on, where the Claude tab is turned on.